# Memo to platform owners: January 2027 Claude Platform follow-ups, by team

Each item goes to the team that owns the affected code.

**Identity team: member sync.** Our sync job copies people from the company directory into our Claude Console organization. Before January 7, 2027, Admin API requests to remove an admin or change an admin's role failed, so a wrong entry for an admin had no effect. On that date the Admin API became able to manage admins in most Claude Console organizations, and those requests can succeed. Please inspect what the job sends for every admin.

**Developer tools team: plugin monitor.** The monitor uses the Plugins API and looks in a plugin's scan result to find failed updates. That logic has to be updated. A change announced on January 7, 2027 lets Git-synced updates to member-owned plugins wait for their content scan while members keep the version they have. It reaches organizations gradually, so don't take unchanged behavior today as a sign that we're unaffected.

**Data team: preferences reader.** The Compliance API's user preferences endpoint is in beta, and on January 5, 2027 it began withholding saved instructions for some members. The affected group is some of the members who were part of a domain claim or who started moving data from their personal account into an organization. They appear to have no instructions, and saving new ones later doesn't make any show up. Stop labeling an empty result as "nothing saved".

**Mobile team: model choice.** Also on January 5, 2027, iOS and macOS apps that use App Attest became able to call Claude Opus 5.6 and Claude Fable models. These models require 30-day data retention. If the app moves to one of them, check its App Store privacy details.